The `status` field on a Claude Messages API `tool_result` block has two values with equivalent spellings. `status: "completed"` means the same as a block that has neither `status` nor `is_error`. `status: "failed"` means the same as `is_error: true`, and in both forms the `content` must be text and can't be empty. Choose one spelling per block, since `status` and `is_error` can't appear together, even when `is_error` is `false`. The third value, `running`, marks a call that accepts more results under async tools. Batch processing allows no `status` field.